Jobs for an event-ticketing agent started being turned away right after a developer added a line to the container image that pre-made the folder for the agent's saved notes. The folder was empty and writable, so the refusal looked odd.

Pre-making it is the cause. In a self-hosted Claude Managed Agents environment, `EnvironmentWorker` (the Python, TypeScript or Go SDK worker) owns each memory store's directory for its whole life. It creates the directory when a session starts and removes it at session end. If something already exists at that path, the worker refuses the work item, the unit of queued work it had claimed.

So for a store named "User Preferences", drop any step that creates `/mnt/memory/user-preferences/`. The image or host should supply only a writable parent. On a host, that is:

```bash
sudo mkdir -p /mnt/memory && sudo chown "$USER" /mnt/memory
```